Two problems land on a junior developer at a meal-delivery startup in the same morning. A nightly Apache Airflow job failed for reasons she cannot see, and she has been asked to write a new pipeline with little experience to lean on.

The marketplace listing for the Astronomer Data Agents plugin for Claude names a key capability for each problem. For writing, it offers a structured DAG authoring workflow with validation checkpoints, a DAG being the definition of an Airflow pipeline. For the broken job, it offers deep failure diagnosis with root cause analysis, which means looking for the underlying reason behind a failure.

She reaches both through ordinary prompts, since the plugin's skills are invoked automatically based on what she asks. The listing suggests "Debug why my etl_pipeline DAG failed last night" and "Write a DAG that loads CSV files from S3 into Snowflake on a daily schedule".